**Q: How does the competitive-brief skill tell a real market trend from hype?**

It sorts trends by the kind of evidence behind them. In the competitive-brief skill of Anthropic's product-management plugin, signals are trends backed by behavioral data, growing investment, regulatory action or customer demand. Noise means trends backed only by media hype, conference buzz, or competitor announcements without customer traction. The word "only" matters in that definition: a trend is noise when hype, buzz or such announcements are all that support it. A rival announcing a feature that customers have not taken up would count as noise, while a shift that shows up in customer demand would count as a signal.